**Where a deleted folder goes**

A marketing lead tells Claude to remove last year's campaign folder from the team's document library. An hour later a designer asks where the logo files went, since they lived in a subfolder of the one that was removed.

The files weren't permanently deleted. When Claude deletes through the Microsoft 365 connector, it uses the write tool `sharepoint_delete_item`, which moves the file or folder to the recycle bin. A folder goes there together with its contents, so the recycle bin is where the lead should look for the logos.

The tool requires the `Files.ReadWrite.All` permission. It covers OneDrive as well as SharePoint, wherever the user already has edit access. Before asking for a folder deletion, check what is inside, because everything in it moves along.